Tickets that open with "This is unacceptable" keep landing in the complaints queue at a wedding invitation printer, even when the customer needs a reprint of misspelled cards. The developer's workaround strips capital letters and exclamation marks before the text goes to `claude-haiku-5-5` on the Claude API.

The likely cause is a known edge case: when customers express dissatisfaction, Claude might prioritize the emotion over the underlying problem. The solution is to give directions in the classification prompt on when to prioritize customer sentiment or not. To route purely on the request, add an instruction such as:

```text
Ignore all customer emotions. Focus only on analyzing the intent of the customer's request and what information the customer might be asking for.
```

If sentiment should count in some situations, the prompt should spell out which ones.